Maya runs product for a small meal-kit company, and every planning meeting begins with the same question: what are customers actually saying? Her company's customer feedback sits in Chattermill, while her drafting and planning happen with an AI agent that has no link to that feedback. She wants the two connected.

The Claude marketplace on claude.com lists a plugin for this purpose, named Chattermill. Its listing states the job in one sentence: "Connect your AI agent to Chattermill customer feedback." That matches Maya's gap, since her feedback is already in Chattermill and the missing piece is the connection to her agent.

The listing is at https://claude.com/marketplace/plugins/chattermill. The plugin includes two parts, the Chattermill MCP server and a skill called chattermill-best-practices. Maya would sign in to the MCP server with her Chattermill account.